**When the result arrives before the call (Managed Agents, Python)**

Events can come out of order under async tools in Claude Managed Agents: the error result for a closed subagent call usually gets copied to the primary thread's stream, at times before the call itself. Skip such calls, and calls on terminated threads. Code already in progress continues after a close, and a self-hosted worker may execute a closed call anyway. Before each step that cannot be undone, consult a set of call IDs filled from result events such as `user.custom_tool_result`:

```python
if event.type == "user.custom_tool_result":
    closed.add(event.custom_tool_use_id)
```